Priyanka manages the office at a mid-sized architecture firm, and the partners have asked her to get Claude running for the whole staff. She has used Claude on her own, but she has never set it up for other people. Her first web searches return a jumble of forum posts, and she wants one place written for someone in her position.

That place is the Claude Help Center at support.claude.com, in the collection called "Team and Enterprise plans." A collection is a group of help articles on one theme, and this one covers setting up a workspace, adding seats, and administering Claude across an organization. Those are Priyanka's three jobs: the initial setup, seats for her colleagues, and ongoing administration. She can open the collection directly at https://support.claude.com/en/collections/9387370-team-and-enterprise-plans and bookmark it for later questions.